**Adding and withdrawing tools by reference**

Managing tools by reference is the fix for tool-related prefix breaks in Claude's preserved thinking, where a replayed `thinking` block is valid only if the conversation before it is unchanged. Each tool's text stays frozen for the whole life of the conversation, and availability changes by referring to tools instead of rewriting their definitions. This avoids `tool_schema_changed` and `tool_set_changed` on models such as Claude Fable 5.1. An alternative exists in beta: under `inline-tools-2026-09-15`, append a `tool_addition` that carries the new definition.